**Q: I assumed the tax-season-organizer skill just drops a markdown file with my 1099 list. Is that what I get unless I ask for something else?**

No. The tax-season-organizer skill, part of Anthropic's small-business plugin in the GitHub repository anthropics/knowledge-work-plugins, tells Claude never to default to a markdown file. Both of its deliverables, the quarterly estimated tax summary and the year-end 1099 package, are supposed to arrive in whatever format the owner has stored as a preference. Claude is instructed to find that setting in the `Output preference` field of the `## Business context` block, following the shared style guide rule in `../../shared/artifact-style.md`. Markdown is one of the preferences an owner can store, but the default is a visual artifact, meaning an HTML page in the house style.